Reflect is a monthly recap of how a person uses Claude. The Claude changelog announced it on July 9, 2026, labeled as a beta, in an entry titled "See a monthly recap of how you use Claude." The same entry introduced the ability to set break reminders and quiet hours. Its product is listed as Claude and its account type as Individual.